**Which comes first, the gateway or the install?**

A pet food subscription company is scheduling two tasks for a Claude Enterprise project. One is a fresh deployment for the fulfillment team. The other moves an existing support-team deployment behind the company's web gateway. The developer's draft plan installs first and handles the gateway afterward.

For a new MCP tunnel in Claude Enterprise, the order is reversed: forward proxy preparation happens before the Helm or Docker Compose setup begins. The step that sets the proxy's address in `HTTPS_PROXY` is skipped as long as that install's own files haven't been written.

The support team's running stack is handled from the files it already has, and the same goes for a setup that failed. On Helm, the developer needs `values.yaml`. On Docker Compose, two files are needed, `docker-compose.yaml` and `.env`.